**Before touching anything, I want to establish what `anthropic` version this Python project is on. One command enough?**

One command gives you half the picture. Check two things. First, read the `anthropic` requirement that the project declares in its manifests, such as `pyproject.toml`, `requirements*.txt`, `setup.py`/`setup.cfg` or `Pipfile`. Second, if the project has an environment you can run, print the version of Anthropic's Python SDK installed there:

```bash
python -c "import anthropic; print(anthropic.__version__)"
```

With no environment available, the declared requirement is what you go on. The result shapes a 0.x to 1.x upgrade: a project that turns out to be on 1.x already skips the dependency bump and only needs its call sites cleaned up.